A cloud cost analyst at a media group tracks spending by Google Cloud project. Staff sign in to Claude Desktop on 3P with the company's identity provider, followed by a token exchange at GCP STS. She wants the billing and quota for that exchange assigned to a shared platform project, separate from the project that runs Vertex AI inference.

The key for this is `inferenceVertexWorkforceUserProject` ("Workforce Identity billing project", a string, since version 1.10628.0). It names the GCP project for STS billing and quota. When unset, it defaults to the Vertex project ID in `inferenceVertexProjectId`.

```json
{
  "inferenceVertexProjectId": "media-inference",
  "inferenceVertexWorkforceUserProject": "media-platform"
}
```

Both keys require consent when a bootstrap server delivers them: the user approves the value unless machine-scoped device management set that server's address. `trustBootstrapDelivery` overrides that default.